`client.beta.organization.spend_limits.increase_requests.approve` is the Python SDK beta method that approves a member's pending request for a higher spend limit in the Spend Limits API (Claude Enterprise organizations only). It takes the request ID and the new limit as `amount`, in minor currency units. Passing `suppress_notification=True` stops the email that Anthropic sends the member by default. An Enterprise Admin API key with `write:spend_limits` is required.

```python
client = anthropic.Anthropic()

increase_request = client.beta.organization.spend_limits.increase_requests.approve(
    "slir_01AbCdEfGhIjKlMnOpQrSt", amount="75000", suppress_notification=True
)

print(f"status: {increase_request.status}")
```